Microsoft Foundry calls for two requests to the account team from a company whose customers (end customers) apply to Anthropic for zero data retention (ZDR) on Claude. One is to link the company's Foundry organization. The other is to explain how approved end customers' traffic should be sent, which needs asking because ZDR on a cloud platform can cover a whole account, project, or subscription.